# Lint rules for outgoing Messages API requests

Our request linter inspects `messages` before a call to the Claude Messages API. Each rule prevents a 400 `invalid_request_error` that a request with async tools (one that has the wait tool, a running result, or a late result) can return. A running result has `status: "running"`, and a late result follows an earlier result of the same call.

**R1: known status.** Flag any `status` other than `"running"`, `"completed"` or `"failed"`. A value such as `"done"` gets `Input should be 'running', 'completed' or 'failed'`.

**R2: one failure marker.** Flag a block with both `status` and `is_error`, whatever `is_error` holds, including `false`. The API answers `` `status` and `is_error` cannot be sent together ``. The fix deletes `is_error` and reports failure through `status: "failed"`.

**R3: text-only failures.** When a result has `status: "failed"` or `is_error: true`, flag images and other non-text blocks in `content`. They return ``all content must be type `text` if `is_error` is true``.

**R4: prompt answers.** For each Claude response, confirm that the following message opens with a result for every call in it, wait calls included. A missing result, or content placed ahead of a result, gets `` `tool_use` ids were found without `tool_result` blocks immediately after ``.

**R5: solitary `tool_reference` blocks.** Flag text, an image or a document beside them, which returns `cannot be mixed with other content`. Also flag them in any running or late result, even alone, where the error is ``a `tool_result` that holds a `tool_reference` block``. A tool that can return these blocks should get one final result per call, sent after it finishes.